A robotics student is trimming Zoom's example code into the smallest possible Windows program and is tempted to delete a loop near the end that seems to do nothing useful. It should stay. According to the Zoom plugin's samples reference, all Zoom Video SDK Windows samples include a Windows message loop, and the skeleton sample's code marks it as "CRITICAL".

```cpp
while (!g_exit) {
    MSG msg;
    while (PeekMessage(&msg, NULL, 0, 0, PM_REMOVE)) {
        TranslateMessage(&msg);
        DispatchMessage(&msg);
    }
    Sleep(10);
}
```

The outer `while (!g_exit)` keeps running until the exit flag is set. Inside it, `PeekMessage` with `PM_REMOVE` drives an inner loop that hands each message to `TranslateMessage` and then `DispatchMessage`. After the inner loop finishes, `Sleep(10)` pauses before the next pass.